**Q: What's "Interactive content" in Claude Desktop, and do I have to enable it for our connectors' widgets to show?**

You don't need it for those: connectors' widgets showed whether the setting was on or off. Interactive content, the setting `mcpAppWidgetsEnabled`, arrived in Claude Desktop v20.10192.0 (2026-12-29) for third-party (3P) deployments and was off by default.

When it was on, Claude could answer with a chart, a quiz, or another card. Claude could also include pictures, provided web search used Brave, and for that you had to allow the host `imgs.search.brave.com`. If you review activity through OpenTelemetry, be aware that it left the cards out.